**Branching on the result when resolving Slack IDs**

Code that resolves Slack IDs against the beta Claude Tag API (Claude Enterprise only) needs three branches, provided that it sends all the Slack ID parameters.

- `404`: the workspace isn't yours, or it is an Enterprise Grid workspace that isn't set up.
- No items: nothing is set up under these IDs. A channel shared Grid-wide might sit under the Grid's ID.
- A single item: it is set up, meaning that Claude Tag keeps its settings record.

These are the lookup results of List Slack Workspaces and List Slack Channels.